While tidying the prompt for a real estate listing generator that runs in batches on Claude Fable 5.1, a developer is tempted to shorten its first line to "Work independently." The line came from Anthropic's autonomy block, a system prompt addition that discourages the model from ending its turn before the work is done.

That edit would alter the part that carries much of the block's effect: telling Claude Fable 5.1 that the user isn't watching. The opening should stay as written:

```text
You are operating autonomously. The user is not watching in real time and cannot answer questions mid-task, so asking 'Want me to…?' or 'Shall I…?' will block the work.
```

The wording gives the model a reason along with the rule, namely that a mid-task question has nobody to answer it and so blocks progress. The developer should leave this opening untouched in the listing generator's system prompt.